Reading about a national sexual assault hotline, a service designer wonders why it chose a few particular messaging apps when so many exist. What test does a new way of making contact have to pass?

William Bondurant, CTO of RAINN (the Rape, Abuse & Incest National Network), told Anthropic that every channel RAINN builds has to be anonymous, confidential and encrypted. His reason is that survivors can have real fear of repercussions in reaching out for help, so they need to know they can trust the channel completely. Of the conversations he said, "I don't know who you are. You don't know who you're talking to on the other end." He added that trust has to extend to the platform itself, beyond RAINN's own promise to the survivor. In his view, Signal, WhatsApp and Telegram work because no one, whether employees or bad actors, can see the messages.